Authentication on Claude Platform on AWS comes in two forms. The primary one is AWS IAM with Signature Version 4 (SigV4) request signing, the enterprise-native path, which works with the IAM policies, roles and auditing that you already have in AWS. The second is API key authentication, meant for simpler integration paths such as scripts and local development. Both forms share one base URL and one request format.